**CIMD or DCR endpoint for an OAuth MCP server**

CIMD and DCR are the auth flows covered by the reference files of Anthropic's `mcp-server-dev` plugin. The last item of the deployment checklist in its `build-mcp-server` skill says that a remote streamable-HTTP MCP server needs an endpoint for one of the two implemented. The item is conditional and applies if the server uses OAuth. For the details, the checklist points to the skill's `auth.md` reference.